Session cost that barely moves as pauses grow more frequent appeared with one prompt cache setting on Claude Sonnet 5: $0.70, $0.70, and $0.71 USD with none, 5%, and 10% of turns paused. The 5-minute cache started cheaper at $0.60 USD, then climbed to $0.69 and $0.99 USD. Its tie at 5% reflected pauses that happened to land where the prefix was small. Anthropic measured this on a 20-issue triage job, with Sonnet 5 cache reads at $0.20 USD per million tokens. The nearly flat setting was the 1-hour cache duration.